A family-history society asks the maker of a genealogy transcription tool to make sure its monthly AI charges stay modest. The developer lowers the spend limit on his own production workspace and reports the job done, yet the society's charges keep growing.

The society pays through Linked billing, a beta feature of Claude Platform OAuth that bills marked Claude API requests to the customer's Claude organization. Spend limits that the developer sets for his organization and its workspaces don't apply to those requests. Two customer-side controls do: the monthly spend cap that the society can set for the app, and its organization's monthly spend limit. Once either is reached, the Claude API refuses the request and never charges the developer instead. The developer's usage-tier monthly spend cap is a separate matter and still applies to these requests.